Two coworkers at a small soap company are adding slides to a presentation, and the new titles look different from the old ones. One has typed the headings in the same plain font as the paragraphs. They need to know which typeface belongs where.

Their deck follows Botanical Garden, a theme in the theme-factory skill of Anthropic's anthropics/skills GitHub repository. The theme assigns one font to each kind of text. Headers use DejaVu Serif Bold, and body text uses DejaVu Sans. The mismatch came from setting headings in the body font.

The fix is to change every slide title and heading to DejaVu Serif Bold and leave paragraphs in DejaVu Sans. Both fonts are listed under "Typography" in the file `skills/theme-factory/themes/botanical-garden.md`.